**A handler that branches on a custom tool's permission result**

Logic that reads the permission result from a custom tool event finds nothing to read if the agent's custom tools were all defined without a policy. In the Amazon Bedrock beta of Claude Managed Agents, the fix is made in the agent's tool definitions: give one or more custom tools a `permission_policy`, written `PermissionPolicy` in C# and Go or `permissionPolicy` in Java and PHP. That setting is the requirement for `agent.custom_tool_use` events to contain `evaluated_permission`.